**Colorize Photos for Claude is just a single skill, right? Nothing that links to an outside site?**

No, it has two parts. The Colorize Photos plugin in the Claude marketplace includes a connector as well as a skill. The connector is called Megascenes Colorize Photos, and it connects to megascenes.com. The skill is named `colorize-photos`, and it is described as being for use whenever someone asks for a colorized photo. Both appear under what the plugin includes. The link to megascenes.com fits the plugin's stated purpose, which is bringing black and white photos from a user's MegaScenes library back to color.